**Is naming the Skill enough, or do I need a tool too?**

*First time with Agent Skills on the Messages API. I want Claude to make a PowerPoint deck. I figured that I'd just reference the Skill and leave tools out.*

You need both parts. First, list the Skill in `container.skills`, giving its `type` and its `skill_id`; when you use several Skills, give those two fields for each one. Second, include the code execution tool in the same request. The tool is required because its container is the place where Skills run. Keep that container's limits on the Claude API in mind: no network access and no package installation during execution. Managed Agents is configured differently, through the agent's `skills` array or a GitHub repository mounted on the session.